**A provider prompt can mean the wrong organization**

Suppose you're connecting a bucket for Enterprise Frontier Safeguards (beta) and the Claude Console's **Connect storage** dialog asks which provider to use, or doesn't prefill the expected project number. On one platform, that shows you're in the wrong organization, and the remedy is to open the Console from the project whose organization will use the bucket. In the right organization, the provider question is skipped and that project's number is already entered. The platform is Claude Models on Google Cloud (Anthropic managed).